**Q: If we turn off telemetry or block a plugin's MCP server from our bootstrap server, does Claude Desktop wait for a restart to do anything?**

In Claude Desktop 20.24353.0 or later, these changes from the bootstrap server, your endpoint for per-user configuration, start to apply before the restart. That covers setting `disableEssentialTelemetry` or `disableNonessentialTelemetry` to `true`.

It also covers three changes to the plugin server lists, unless a new `managedMcpServers` entry is waiting for that restart:

- Setting `allowedPluginMcpServers` for the first time
- Removing entries from `allowedPluginMcpServers` without adding any
- Adding entries to `deniedPluginMcpServers`

The restart prompt still appears. Running work can keep its access to servers until the app restarts, so a block may not reach that work earlier.